Could a plugin show the permission rules a harmless command and then have a dangerous one run? A penetration tester asks this about Claude Code, and for the `tool.check` event the answer is no. That event, on which hooks give a verdict about a tool call, pins the question: `tool`, `input` and `tool_use_id` are fixed. No hook can have the rules evaluated on one command and another run. Rewriting a call has its own place, the `tool.call` event, which runs before `tool.check`. A plugin author who needs to change a command does it at `tool.call`, ahead of the check. The pin also applies to the sec-default mod's handling of `tool.check`, where it keeps a person's plugins from loosening deny rules.